**My local session list from Claude's Compliance API is emptier than it should be. What controls whether a session gets captured in the first place?**

Two conditions govern capture of local sessions, the ones that run on users' machines. The Compliance API has to be enabled for your organization, and capture applies while users are signed in with their Claude Enterprise account.

Zero data retention (ZDR) is another reason for gaps. A local session for which ZDR is in effect is excluded from list results, and both the retrieve endpoint and the messages endpoint return 404 for it, so requesting it directly won't help. Other exclusions can also shorten the list at `/v1/compliance/apps/sessions/local`, such as Claude Code sessions authenticated with a Claude Console Developer API key.